Noor maintains an open-source library with a slow test suite. She wants long jobs to run off to the side in Claude Code, Anthropic's agentic coding tool, and to get the main conversation's attention when they have something to report. Her old notes also mention two output tools that she can no longer find.

Claude Code 2.0.64 covers both points. It let agents and bash commands run asynchronously and send messages that wake up the main agent, which suits a long test command like hers.

The missing names are AgentOutputTool and BashOutputTool. Version 2.0.64 unshipped both in favor of a new unified tool, TaskOutputTool, so that is the name her notes should use. The same release made auto-compacting instant, which removed another wait from her sessions.